Sara joined a team whose repository turns on a linting add-on for Claude Code. She doesn't want it. She removed it from her machine, but the project's settings still switch it on, and she doesn't want to edit a shared file and change things for her colleagues.

The add-on is a Claude Code plugin, and the command that removes one is `claude plugin uninstall`. A project can enable a plugin in its own `.claude/settings.json`. Claude Code 2.1.359, released on January 5, 2027, improved the uninstall command so that it says when that file still enables the plugin, and how to disable the plugin just for you.

Sara checks her version with `claude --version`, runs `claude plugin uninstall` for the plugin, and follows the instructions it prints. The project's settings file stays as her team wrote it.